**Q: I'd like two separate Telegram bots hooked to Claude Code on the same computer, say one for a side project and one for my main repo. A colleague told me the plugin is limited to a single bot per machine. True?**

Your colleague is mistaken. The Telegram plugin for Claude Code (`telegram@claude-plugins-official`) can run multiple bots on one machine, with different tokens and separate allowlists. An allowlist is the access policy that keeps strangers from getting pairing-code replies from the bot. To set this up, point `TELEGRAM_STATE_DIR` at a different directory for each instance. With two bots, that means one directory for the side-project instance and another directory for the main-repo instance.